The dcf-model skill in Anthropic's financial-services repository ends with a validation checklist for a discounted cash flow (DCF) model. Operating expenses (OpEx) must be based on revenue, not gross profit. Terminal value should be 50-70% of enterprise value (EV), and the terminal growth rate must be below the weighted average cost of capital (WACC). The tax rate should fall between 21% and 28%. The file must be named in the form `[Ticker]_DCF_Model_[Date].xlsx`.